# One afternoon in the life of a versioned agent: a timeline

This timeline follows a code-triage agent built on Claude Managed Agents (beta). An agent there is a persisted config whose versions are immutable, and a session is one run that references it. The labels A and B stand for two versions.

**13:00.** The team commits a file that defines the agent and runs `ant apply`, the `ant` CLI command that syncs it. The agent's ID is recorded in `claude-lock.json`. The agent is at version A.

**13:20.** A worker loads the ID and calls `sessions.create()` with the string form, `agent: "agent_abc123"`. The string means the latest version, so this session pins to A at creation.

**14:00.** The prompt needs a new rule. The general way to change an agent is `POST /v1/agents/{id}`, with no new agent created. This agent is managed by `ant apply`, though, and an update made outside the files would make the next `ant apply` refuse to run. An engineer edits the file and re-runs the command. The change creates version B, and A remains as it was.

**14:01.** The session from 13:20 is still working. It stays on A.

**14:30.** Another worker starts a session with the same string and gets B.

**15:10.** A comparison run needs the earlier prompt, so it names the version explicitly in TypeScript:

```typescript
const session = await client.beta.sessions.create({
  agent: { type: "agent", id: agentId, version: versionA },
  ...sessionOptions, // the run's other session settings
});
```

That session runs on A while B is the latest.